**Q: Can someone trace the in-app Workforce Identity sign-in in Claude Code? Which values go to our identity provider, and which go to Google?**

In Claude Code 2.1.345 and later, under an Enterprise Admin Console connection, there are two exchanges.

Your identity provider receives the authorization code and the refresh token of the in-app Workforce Identity sign-in, and it returns an ID token.

Google, at `sts.googleapis.com`, receives that ID token, your **Workforce Identity audience**, and your **Workforce Identity billing project**. When the billing project field is empty, Claude Code sends your **GCP project ID** in its place. Google answers with a Google Cloud access token, which Claude Code uses to sign model requests.